**Lab exercise: two ways a custom tool call ends without running (Python SDK)**

In Claude Managed Agents (beta), your application executes custom tools, and each call arrives with an outcome in `evaluated_permission`. This exercise contrasts a call that you refuse with a call that the server refuses.

**Case 1: the outcome is `ask`.** The tool must not run yet. Decide first, then report the decision in a `user.tool_confirmation` event that carries the call's event ID. Here the application says no:

```python
client.beta.sessions.events.send(
    "sesn_011CZkZAtmR3yMPDzynEDxu7",
    events=[
        {
            "type": "user.tool_confirmation",
            "tool_use_id": "sevt_011CZkZcNqT9bT4Xuw6Zr3Mo",
            "result": "deny",
            "deny_message": "This ticket is closed. Add the note to the follow-up ticket.",
        },
    ],
)
```

The tool stays unexecuted, and the agent receives a rejection that includes the `deny_message`. Had `result` been `"allow"`, the application would then run the tool and send its result.

**Case 2: the outcome is `deny`.** Execute nothing and move on. The agent receives a tool result stating that the call was denied. Do not send a confirmation: the API answers with a 400 error when the event's outcome is not `ask`, and a client cannot override a call that the server denied under `auto`.

**Question.** After adopting an SDK tool runner, which of the two cases still needs your code?

**Answer.** Case 1. Tool runners in Python SDK 2.16.0 and later (also TypeScript SDK 1.16.0, Go SDK 2.17.0, and later) take over the allow, ask, and deny logic, so they skip the denied call. Sending the confirmation shown above remains your application's job.